The tech lead of a mobile game studio notices that his developers merge more code than ever since they started using AI coding tools, yet tickets for broken builds and slow tests keep aging. He wonders whether other teams see the same pattern.

CircleCI describes this tension among its customers. Test optimization, build fixes and pipeline improvements pile up in backlogs while everyone focuses on shipping features, so technical debt compounds and velocity gradually erodes. CircleCI sees the problem intensifying as AI tools generate code faster than teams can maintain it. That is why it built Chunk, its autonomous agent built with Claude. The goal was an agent that could pick up routine maintenance and validate its own fixes before a human ever sees them. CircleCI also needed to solve the problem internally before it could credibly help customers with it.